**`start_char_index` and `end_char_index`**

These two fields locate a quote in a Claude API `char_location` citation, the kind returned for a plain-text document. Both count characters from the start of the document, with the first character numbered 0. `start_char_index` is where the quote begins. `end_char_index` is the first character after the quote, so it is one past the end and not part of the quote.

```python
"start_char_index": 47,  # where the quote starts
"end_char_index": 95,    # the first character after the quote
```